**The settings endpoint's deliberately uniform 404**

`GET /v1/compliance/organizations/{organization_id}/settings` in the Claude Compliance API intentionally gives one 404 `not_found_error` body for three cases: the key does not cover the organization, the ID is not a valid UUID, or the endpoint is not enabled for the parent organization. The response therefore does not reveal whether an organization exists.

```text
organization `91012d09-e48b-438e-a489-1bebfd8fa6f9` not found in this organization's hierarchy
```

Verify the ID against List organizations. A known-good ID that still fails means the endpoint is not enabled, so contact your Anthropic representative.